**Listing commands and quitting a Claude Code session**

To leave a running Claude Code session in the terminal, a user can press Ctrl+D two times or type a command, and that command is `/exit`:

```text
/exit
```

A user who wants to see which commands the session offers also types a command at the Claude Code prompt after startup. The list of available commands appears with `/help`:

```text
/help
```